Running agent tools in a sandbox you host is possible on the Claude API, on Claude Platform on AWS, and on Claude Models on Google Cloud (Anthropic managed), with beta status on each. Choosing Google Cloud means building a worker yourself that calls the Environments Work endpoints. The feature is self-hosted sandboxes in Claude Managed Agents, and its beta header is `managed-agents-2026-04-01`.